**Something in our org is hammering the Claude API, and it might be a bot account rather than a human. How do I get a monthly leaderboard by call count?**

Group by `actor`, the identity each request is attributed to, and order by `requests`. That puts users, service accounts and API keys in one ranking. With the Python SDK and the beta Usage and Cost Analytics API:

```python
client = anthropic.Anthropic()

rows = client.beta.organization.analytics.usage.list(
    starting_at="2026-09-01T00:00:00Z",
    ending_at="2026-10-01T00:00:00Z",
    group_by=["actor"],
    order_by="requests",
    limit=25,
)

for row in rows:
    print(f"{row.group.actor}: {row.usage.requests}")
```

The busiest actors come first. `row.group.actor` is an object whose `type` tells you the kind of identity, or null when usage can't be attributed, and `row.usage.requests` is the count. Note that `limit=25` is only the page size: the SDK fetches further pages as you iterate, so stop the loop yourself if you want just the top 25.